A macro hedge fund analyst is asked on Monday whether holding a high-yielding currency against a low-yielding one still pays for the risk. She normally pulls prices, forwards, option volatility and a year of history from separate places and lines them up by hand.

The LSEG Financial Analytics Plugin, a partner-built plugin in the GitHub repository anthropics/financial-services, has a command for this: `/analyze-fx-carry`, defined in plugins/partner-built/lseg/commands/analyze-fx-carry.md. It evaluates FX carry trade opportunities for one currency pair by combining five things: spot rates, forward points, the carry term structure (carry across maturities), volatility risk and historical price context. The data comes from LSEG's FX pricing, forward curve, volatility surface and historical data tools. Like the plugin's other commands, it chains several tool calls into one analysis, so she does not have to call each tool separately.